**nvflare-autofl-report**

`nvflare-autofl-report` is the reporting skill in the NVIDIA FLARE plugin listed in the Claude marketplace. It works on an NVFLARE (NVIDIA FLARE) Auto-FL campaign that has been stopped or interrupted. For such a campaign it generates four outputs: a reproducible final report, a literature-outcome synthesis, a JSON summary, and a refreshed progress plot.